**Design rationale of SEP-973**

SEP-973, the Model Context Protocol (MCP) proposal created 2025-07-15 that adds the optional `icons` and `websiteUrl` fields, builds on prior work in web manifests. It merges the changes from two pull requests, PR #417 and PR #862, into a single enhancement. The design also supports multiple icon sizes, such as `48x48`, `96x96`, or `any` for vector formats, to accommodate different client UI needs.